Halfway through a long data-cleaning job for a logistics dashboard, a developer notices the agent is costing more than expected. He tries to put a spending limit on the running job and receives a 400 error.

That is how session budgets work in Claude Managed Agents (beta, header `managed-agents-2026-04-01`). A budget, the hard cap on a session's spend at list prices, can be attached only at creation. A session that started without one cannot gain one later.

For future jobs, he passes the `budget` field when creating the session, even if the first figure is only a rough guess. A session created with a budget stays adjustable, since its cap can be changed or removed at any time. When the cap has already paused the session, changing or removing it resumes the work that the budget paused.